Skipping straight to giving the setup component a certificate authority (CA) is possible on a Claude Enterprise MCP tunnel when a suitable CA already exists. You neither generate a new one nor add anything to the tunnel, and you deploy the existing `ca.crt` and `ca.key`. Several clusters sharing one CA is an example. The CA qualifies only if it's active on the tunnel, setup hasn't refused it, and you made it for the same option, "Your own CA".